**Q: My Zoom App's backend now has the authorization code. What exactly do I send to Zoom to turn it into tokens?**

Following the In-Client OAuth example in the partner-built Zoom plugin (Anthropic's knowledge-work-plugins repository), you POST to `https://zoom.us/oauth/token` with four params and a Basic Authorization header:

```javascript
const tokenResponse = await axios.post('https://zoom.us/oauth/token', null, {
  params: {
    grant_type: 'authorization_code',
    code,
    redirect_uri: process.env.ZOOM_APP_REDIRECT_URI,
    code_verifier: req.session.codeVerifier
  },
  headers: {
    'Authorization': 'Basic ' + Buffer.from(
      `${process.env.ZOOM_APP_CLIENT_ID}:${process.env.ZOOM_APP_CLIENT_SECRET}`
    ).toString('base64')
  }
});
```

The params are `grant_type: 'authorization_code'`, the `code`, a `redirect_uri` taken from `ZOOM_APP_REDIRECT_URI`, and the `code_verifier`, which is the PKCE verifier saved in the session. The header is the base64 encoding of `ZOOM_APP_CLIENT_ID:ZOOM_APP_CLIENT_SECRET`.